**Q: How are the tools in nCino Mortgage Admin MCP named, and which ones deal with loan officers?**

Every tool shown in the plugin's Claude marketplace listing begins with the prefix `ncino_mortgage_`. The loan officer tools of nCino Mortgage Admin MCP include these six:

```
ncino_mortgage_create_loan_officer
ncino_mortgage_get_loan_officer
ncino_mortgage_change_loan_officer_org
ncino_mortgage_demote_loan_officer
ncino_mortgage_disable_loan_officer
ncino_mortgage_enable_loan_officer
```

After the shared prefix, each name has a verb (create, get, change, demote, disable or enable) followed by the thing that it acts on. Five of the six end in `loan_officer`, while the change tool ends in `loan_officer_org`. State licenses for loan officers have separate tools of their own in the same plugin.